An operations administrator for an online school notices that the homework helper built on Claude responds more slowly at some hours, and that a colleague's test through a cloud platform gives different timings. Nobody changed the prompt, model or effort.

Some Claude latency comes from factors that none of the API levers in the Claude Cookbook on latency optimization change. These include traffic load, time of day, rate limits, and the school's own network and client. Latency also depends on whether the app calls the Claude API directly or through a cloud platform, and in which region.

Before retuning prompt caching, effort or fast mode, he should check these outside causes. When comparing two configurations, he can hold the client, network, platform, region and time of day as steady as possible, so a difference in timing is more likely to reflect the setting under test.